Before upgrading self-hosted Claude Managed Agents, the operator of a customer-support bot takes an encrypted database backup. All he has verified is that the file exists and isn't empty. He wants proof that it will load, but he can't take the bot offline during business hours.

Testing a backup needs no downtime. Load it into a second database, named `<database>_restored` after your current one, and delete that database afterward. The deployment keeps running the whole time.

The pass condition is simple: the backup is good if it loads with no error. The load decrypts the file with `age` (version 1.4.0 or later) and the backup key, then pipes it into `pg_restore` with `--no-owner --exit-on-error`.

He shouldn't start a server on the second database, because it would run the backup's unfinished turns again.